**Audit logging for Claude's legacy memory**

Audit logging covers Claude's legacy memory on Enterprise plans only. It records when owners enable or disable the organization-level memory toggles. Standard conversation access logging applies to the memory synthesis, the summary of insights Claude builds from chat history. Edits that individual users make to their own memory are not logged. Legacy memory itself is still used by a small number of Team and Enterprise organizations.